A contractor named Tomasz has just added a rule to his migration guidelines, and nothing has yet put it under pressure. He wonders whether his trial file should avoid the fresh rule or aim straight at it. The first dogfood run of Anthropic's code-migration-kit-with-claude-code aimed at it. That run, preserved in examples/run1-toml, migrated the Python library toml 0.10.2 to TypeScript, and it picked encoder.py as its stress-test file. The first reason listed in selection.md is that encoder.py exercised amendment A1, the rule concerning the InlineTableDict sentinel, at encoder.py line 227. The note calls A1 the "newest, least-tested rule". For Tomasz, the same approach means locating the place in his source code where his new rule applies and counting that in favor of the file that contains it.